**Case study: two agents, two answers on Managed Agents async tools**

An operations team runs two agents on Claude Managed Agents and considered async tools for each. With async tools, an agent keeps working while tool calls run instead of waiting for their results.

**The release agent: off.** This agent asks an engineer to approve a production change, and the team's rule is that nothing proceeds until the engineer decides. Async tools would break that rule. A pending approval holds back only the call it belongs to, so the rest of the agent's work could go on. The agent also has a client written long ago, and an existing client is a second reason to leave the feature off, because async tools change how calls must be answered.

**The triage agent: on.** This one is new, with a client still to be written, and new sessions and deployments are where async tools fit. The team accepted that runtime and token cost may rise. It also confirmed that none of the exclusions applied:

- The agent doesn't run on Amazon Bedrock.
- It doesn't run on a self-hosted Claude Managed Agents server. A self-hosted sandbox is a different thing from that server.
- Its model supports async tools.

For the triage client, the team noted which threads the setting governs. Subagents and workflow-run threads follow it along with the primary thread, so the client must expect waiting calls from all of them on the session stream, each arriving as it comes. An advisor's thread and an outcome evaluation's thread aren't covered.